Marta inherited a payments backend from a contractor who has since left. She doesn't know how the pieces connect, and she wants to learn where an attacker could get in before she builds anything on top of it.

The Claude Security plugin for Claude Code fits this job. It runs a multi-agent vulnerability scan of a codebase inside a Claude Code session, meaning that several Claude agents share the work. By default, when the scan covers a whole repository, the agents map the architecture, hunt for vulnerabilities, and independently review every finding before the report is written.

With the plugin installed, Marta starts Claude Code in the repository, runs `/claude-security`, picks **Scan codebase**, and chooses the whole repository. She should scan only code that she owns or has permission to test, which covers her company's backend but not an unrelated vendor's code.